# Timeline: from local branch to release in anthropic-sdk-typescript

This sequence follows `CLAUDE.md`, the contributor guide of the anthropics/anthropic-sdk-typescript repository, for the case where `.version-manifest.json` exists and lists several packages.

**While coding.** The author may call the lint and test tools directly for quick, targeted checks.

**Before pushing.** The author runs `./scripts/lint` and `./scripts/test`, the same scripts CI runs. No real endpoint is contacted in a default run, and tests that would contact one stay skipped until an environment variable enables them.

**Opening the PR.** It holds one logical change, with a large feature split into stacked PRs. The description covers what was wrong, what changed and how the author knows it works, and it lists each new public name, parameter and option. It flags behavior changes, wire-level changes, breaks in hand-written API, divergence from the other SDKs and whatever went unverified. Behavior changes are ported to the other SDKs and the sibling PRs linked, unless the author says why the change is language-specific.

**Adding entries.** Each package keeps its own `CHANGELOG.md` and `.changelog/` directory, so the PR adds an entry to every package it changes.

**Setting the next version.** A maintainer adds `.changelog/version`, a one-line file with a version above the current one, such as `2.0.0`.

**Release.** Automation writes the version, which is never edited by hand. Any package whose `.changelog/` contains no file is left out. As a result, a change merged under the `skip-changelog` label waits to ship until some other change adds an entry for that package.

In a repository without the manifest, the entry steps differ: automation builds `CHANGELOG.md` and the version files from commit subjects, and a manual edit gets overwritten or conflicts with the release PR.